**Metadata attached to an MCP result**

A Model Context Protocol (MCP) server on version 2026-07-28 can attach metadata to a result through the `_meta` field. That object has one predefined key, `"io.modelcontextprotocol/serverInfo"`, which is optional, and it accepts other keys too. Those keys follow the naming rules of `MetaObject`, the base `_meta` type; for example, any prefix whose second label is `modelcontextprotocol` or `mcp` is reserved for MCP use. This result-specific extension of `MetaObject` is named `ResultMetaObject`.